**Q: I've used `anthropic_workspace` for a while and just noticed `anthropic_beta_workspace`. My understanding is that they point at the same underlying workspaces, so I shouldn't declare one workspace under both. Correct?**

Correct. In the Anthropic Terraform provider, `anthropic_beta_workspace` manages the same workspaces as `anthropic_workspace`, so each workspace should be managed with only one of the two types. The beta type, added in version 0.2.0 (2026-12-15), is the one that can attach an external storage bucket to a workspace with `inference_data_privacy`. If an existing workspace needs to switch types, the documentation page for `anthropic_beta_workspace` explains how to move it over.